**Q: Do I now have to add a default to every field in my existing MCP elicitation requests?**

No. Under SEP-1034, the Model Context Protocol proposal created on 2025-07-22, `default` is an optional field on the elicitation primitive schemas. That keeps the change fully backward compatible, and existing elicitation requests (a tool's on-demand requests for information) continue working unchanged. When you do supply a default, it must match the schema's type: a string for `StringSchema`, a number for `NumberSchema`, a boolean for `BooleanSchema`. For instance, a field with `type: "number"` cannot take a string as its default. `EnumSchema` carries one more rule, which is that its default must be among the `enum` values.